`javascript_exec` and `file_upload` are two members (individual actions Claude can call) of the browser toolset, a beta class in Anthropic's Python and TypeScript SDKs for running the browser use tool. Both start disabled. Turning on either one obliges you to supply a `confirm` callable, the function that approves or refuses calls. If `confirm` is missing, the toolset constructor raises a configuration error.

```python
# MyBrowser is your driver subclass; backend is what it operates.
# Raises a configuration error: javascript_exec is enabled with no confirm
browser = MyBrowser(backend, configs={"javascript_exec": {"enabled": True}})
```